**My cost calculator hardcodes prompt cache reads at 10% of the input price for every Claude model. Is that safe?**

No, the rate depends on the model. As a share of the base input price, a cache read costs:

| Rate | Models |
| :---- | :---- |
| 2.5% | Claude Fable 5.2, Claude Mythos 5.2, Claude Fable 5.1, Claude Mythos 5.1 |
| 5% | Claude Opus 5.6, Claude Opus 5.5, Claude Sonnet 5.6, Claude Sonnet 5.5 |
| 10% | Other models |

On Claude Mythos 5.1, with input at $10 per million tokens, your calculator would report $1.00 per million cached tokens read when the real price is $0.25. Store the rate per model.